Metadata and sensitivity labels go to the AI security server whether or not the uploaded file's content does, so a rule based on Microsoft Purview sensitivity labels (MIP labels) needs no inspection of the whole file. This holds for file checks, the Inference hooks beta that screens claude.ai uploads for Claude Enterprise organizations. The request each check sends is called a file frame, and it includes the content only if **Send file content** is on.